**Reported spend slightly above a hard cap**

Seeing `"53"` in `usage.list_cost` on a Claude Managed Agents (beta) session whose `max_list_cost` amount is `"50"` (both in cents) does not mean that enforcement failed. A model request in flight when the cap is crossed runs to its end, and its cost lands in the total before the session pauses. Monitoring code should expect a figure at the cap or a fraction past it whenever the session's `stop_reason` is `budget_reached`.